Next to a tool's schema in the prompt, Claude can also be shown finished specimens of valid input. A specimen like `{"location": "Tokyo, Japan", "unit": "celsius"}` for a weather tool displays a value format and an optional parameter in use. Taken together, such specimens signal when an optional parameter belongs in a call, which formats apply, and how a complex input is arranged. In the Claude API they come from the tool definition's optional `input_examples` field.